**Experienced dev, new to Claude Managed Agents. What makes up an agent, where does it execute, and can it run on a timer?**

Five things define an agent in Claude Managed Agents: its model, its system prompt, its tools, its MCP servers, and its skills.

Where it executes is decided by environments. An environment places the agent's sessions either in a cloud sandbox or in a self-hosted sandbox on your own infrastructure.

For timed runs, use scheduled deployments, which run the agent on a cron schedule. You configure all of this on the Claude Platform through the Managed Agents API, and access requires a Claude API key.